A proxy service for a sailing-club newsletter tool forwards Claude API data to a web front end, which treats "sent as empty" and "never sent" differently. The Go developer's check reports false for both, so the difference is lost.

In the Anthropic Go SDK, `.Valid()` on a response's `JSON` metadata is false in both cases, but `.Raw()` separates them. Take an illustrative `Animal` response struct with `Name`, `Owners` and `Age` fields:

```go
raw := `{"owners": 1, "name": null}`
var res Animal
json.Unmarshal([]byte(raw), &res)

res.JSON.Owners.Valid() // true
res.JSON.Owners.Raw()   // "1"

res.JSON.Name.Valid()                // false
res.JSON.Name.Raw() == respjson.Null // true

res.JSON.Age.Valid()                   // false
res.JSON.Age.Raw() == respjson.Omitted // true
```

An explicit null gives `respjson.Null`, the text `"null"`, and an absent property gives `respjson.Omitted`, the empty string `""`. The proxy can forward the first as null and drop the second.